**Drawing the boundary for an architecture review: what's inside a Claude Platform IP allowlist and what's outside?**

Inside the allowlist, which is in beta:

- The Claude Console UI.
- Claude API endpoints: Messages, Message Batches, Token counting, Models, Files, and Skills.
- Claude Managed Agents endpoints: Agents, Sessions, Environments, Vaults, and Memory stores.
- The Admin API and the Compliance API, when the key covers only this organization.

Both endpoint groups are checked for API keys and for Workload Identity Federation tokens.

Four offerings sit outside: Claude in Amazon Bedrock, Claude Platform on AWS, Claude Models on Google Cloud, and Claude in Microsoft Foundry. Networking in the Managed Agents runtime is outside too.